During a code review at a market research firm, Devon looks at a teammate's transcription server and asks two things: how long does each credential last, and does the server need to store it between calls?

The teammate had copied the Fast Mode Node Example from the Zoom plugin's scribe skill, which proxies requests to Zoom Scribe. Its `generateJWT()` function sets two timestamps in the JSON Web Token. `iat` is the current Unix time in seconds minus 30. `exp` is `iat` plus one hour, written as 60 * 60 seconds, so the hour counts from the backdated `iat`. Nothing is stored between calls, because the route handler generates a new token for each request as its first step.

```js
// inside generateJWT()
const iat = Math.round(Date.now() / 1000) - 30;
const exp = iat + 60 * 60;

// first line of the POST /transcribe handler
const token = generateJWT();
```